**Managing the workspaces of an organization telemetry destination in Go**

A Go program may need to see which workspaces an organization telemetry destination has, put another workspace on it, or take one off. The Anthropic Go SDK (anthropic-sdk-go) covers those three jobs with the methods `List`, `Add` and `Remove`, in that order. All three live on one beta service, reached from the SDK client through this path:

```go
workspaces := client.Beta.Organization.TelemetryDestinations.Workspaces
```

That service offers no other methods. It belongs to the SDK's `Beta` namespace, under `Organization` and then `TelemetryDestinations`.